The Tone Matrix is a section of the brand guidelines produced by the Brand Voice plugin, dealing with tone for particular contexts. According to the plugin's confidence scoring guide, it is High confidence when explicit tone guidance exists for the context and matches observed behavior. It is Medium when tone is inferred from 3+ examples of content in that context, and Low when tone is inferred from 1-2 examples or extrapolated from similar contexts. Tribe AI built Brand Voice for Claude Cowork.